**Reopening an earlier CLI conversation in Claude Desktop from the shell**

A Claude subscriber can send a past Claude Code CLI conversation to the Claude Desktop app, as long as no other terminal has it open and it isn't still running in the background. A specific session is identified by the ID displayed by `/status`; names and transcript paths are not accepted.

```bash
claude --desktop --resume <session-id>
```

The message `Opening session <session-id> in Claude Desktop` appears and the command exits. When the wanted conversation is the latest one in the current directory, `claude --desktop --continue` opens it without an ID. Both forms need Claude Code v2.1.285 or later.